**Delete an environment in Claude's beta Environments API: which call, and what comes back?**

Use the DELETE method on the environment's own path. The Delete Environment endpoint of the Claude platform's beta Environments API is `DELETE /v1/environments/{environment_id}`, where `{environment_id}` is the ID of the environment to remove. The response is a confirmation that the deletion took place.

```
DELETE /v1/environments/{environment_id}
```

Deleting is a different operation from archiving, which has an endpoint of its own at `POST /v1/environments/{environment_id}/archive`.